**Q: I'm new to this and about to write the message that tells Claude Tag to handle our on-call alerts. What should I make sure is in it?**

That message becomes Claude Tag's standing responsibility for the channel: you send it once, and Claude applies it to later paging alerts that tag it. Cover three points.

- **Who to mention when something breaks.** If you say to mention whoever is on call, Claude mentions that person in its reply.
- **Approval before rollback.** State that Claude waits for a person's approval before it rolls anything back.
- **Reference links.** Link your runbook and your owner list if they are not already in the channel.

Post it as a new message in the on-call channel.